Marta runs the systems for a small logistics firm and is writing a script that wakes the on-call engineer when a warehouse server stops responding. She keeps looking for the place to put her PagerDuty login token and cannot find one.

For this kind of call there is no such place. The PagerDuty API endpoint reference in the pagerduty-api skill, part of the pagerduty plugin in Anthropic's claude-tag-plugins repository, says that the Events API v2 uses the base URL `https://events.pagerduty.com` and takes no `Authorization` header. The `routing_key` in the request body authenticates the call instead. That key is an integration key of 32 hexadecimal characters.

Marta posts to `https://events.pagerduty.com/v2/enqueue`, leaves the `Authorization` header out, and puts the key in the JSON body:

```json
"routing_key": "<32-hex-char integration key>"
```